The Code w/ Claude 2026 session "Building with Claude on Google Cloud" centers on one project, a feedback app. In the session description, the presenters say that they will build this app so that it spans five roles and the full software lifecycle. The description also tells attendees, "You can test the finished app at the end of the session."